At startup, a pet grooming chain's scheduling service should refuse any model ID in its config file that cannot reason between a calendar lookup and the next call. The team uses only Opus, Sonnet and Haiku models and needs an allowlist.

The capability to check is interleaved thinking, Claude Platform's thinking between tool calls. These models in the three families support it:

* **Opus:** `claude-opus-5-6`, `claude-opus-5-5`, `claude-opus-5`, `claude-opus-4-8`, `claude-opus-4-7`, `claude-opus-4-6`
* **Sonnet:** `claude-sonnet-5-6`, `claude-sonnet-5-5`, `claude-sonnet-5`, `claude-sonnet-4-6`
* **Haiku:** `claude-haiku-5-5`

Two more IDs deserve a separate, conditional list. `claude-opus-4-5-20251101` and `claude-haiku-4-5-20251001` are supported, but they interleave only with the deprecated extended thinking and the beta, whose header is `interleaved-thinking-2025-05-14`. The validator should accept them only when the service is set up for both. On the Messages API, interleaved thinking is part of adaptive thinking and on by default.